A travel-itinerary agent is supposed to quote only from a few partner hotel sites. Its developer runs the agent's tools in his own container and added firewall rules there, yet the agent keeps citing pages from across the web.

The firewall never sees that traffic. In Claude Managed Agents, a self-hosted environment (`config.type: "self_hosted"`) moves bash, file operations and code into his container, but `web_search` and `web_fetch` are the exception: they run on Anthropic's servers in self-hosted and cloud environments alike.

The control belongs in the agent toolset, the configuration of the agent's built-in tools. There he can restrict the two web tools with `allowed_domains`, listing the partner sites, or with `blocked_domains`, listing sites to exclude. If the agent needs no web access, he can turn both tools off in the same toolset.